Turning each push to `main` into updated Claude API resources takes five steps on a GitHub Actions `ubuntu-latest` runner. Check out `main`. Install the `ant` CLI at version 2.24.0 by extracting the `linux_amd64` tarball from the `anthropics/anthropic-cli` GitHub releases into `/usr/local/bin`. Fetch the GitHub OIDC token for authentication. Apply the files. Commit `claude-lock.json`, the lockfile of managed resources.

```yaml
- name: Apply
  run: ant apply --yes .
```

The example workflow that does this, `.github/workflows/ant-apply.yml`, leaves out the plan for pull requests.